`waypoints/intervention_metadata.json` is one of the waypoint files kept by the clinical-trial-protocol skill in Anthropic's healthcare plugin (GitHub repository anthropics/healthcare), a Claude Code skill that drafts preliminary trial protocols for devices or drugs. Near the end of Step 4, the subskill titled Clinical Protocol Operations and Statistics, Claude is told to make two edits to this file. It adds `"04-protocol-operations"` to the `completed_steps` array, and it sets the status field as follows:

```json
"protocol_status": "sections_complete"
```